**Does `claude --tmux` work on its own? Also, I use iTerm2 but want real tmux.**

Not on its own. The Claude Code `--tmux` flag creates a tmux session for a git worktree, so it requires `--worktree` (short form `-w`), the flag that starts Claude in an isolated worktree:

```bash
claude -w feature-auth --tmux
```

When iTerm2 native panes are available, `--tmux` uses them. Since you prefer traditional tmux, pass the `classic` value instead:

```bash
claude -w feature-auth --tmux=classic
```